**A long build stops at ten minutes**

Arjun's release agent compiles a game engine, which takes about 45 minutes. The shell call requests an hour, yet it times out after ten minutes.

The cause is how the built-in `Bash` tool in the TypeScript Agent SDK treats `timeout`, a value in milliseconds. For a foreground command it is capped at 600000 by default, and higher values are clamped. With `run_in_background` on Claude Code v2.1.285 or later, `timeout` is instead the background time limit: 1800000 when omitted, and capped at 7200000 unless raised. That Claude Code version needs the SDK release with the same patch number or later.

A 45-minute build outlasts the 30-minute background default, so the call needs both fields:

```typescript
import type { BashInput } from "@anthropic-ai/claude-agent-sdk/sdk-tools";

const build: BashInput = {
  command: "make release",
  run_in_background: true,
  timeout: 3600000,
};
```